**Skipping OAuth discovery when an MCP server's endpoints error**

Two situations call for skipping Claude Code's default OAuth discovery: the standard endpoints of an MCP (Model Context Protocol) server return errors, or you want discovery routed through an internal proxy. In either case, give Claude Code the address of the authorization server metadata directly. Only an `https://` address is allowed, and the `scopes_supported` list found there wins over the scopes advertised by the upstream server. The setting is `authServerMetadataUrl`, placed inside the `oauth` object of the server's entry in `.mcp.json`:

```json
"oauth": {
  "authServerMetadataUrl": "https://auth.example.com/.well-known/openid-configuration"
}
```